**Q: Someone told me the first Claude Agent SDK cookbook recipe builds a research agent in only a few lines of code. True? What does it teach?**

True. Recipe 00 of the Claude Agent SDK recipes in Anthropic's claude-cookbooks repository is "The One-Liner Research Agent", a research agent built in just a few lines of code. It introduces core SDK concepts and shows how the SDK enables autonomous information gathering and synthesis. Its key concepts are basic agent loops with `query()` and async iteration, the WebSearch tool for autonomous research, multimodal capabilities with the Read tool, conversation context management with `ClaudeSDKClient`, and system prompts for agent specialization. The notebook is `00_The_one_liner_research_agent.ipynb`, and the companion code is in `research_agent/`.